The deploy script for a podcast show-notes service contains two pasted IDs, one for an agent and one for its environment. Whoever sets up the project has to find them by hand, although both resources are defined as files and synced with `ant apply`.

`ant apply`, the `ant` CLI command that syncs Managed Agents resources from files, already tracks those IDs in `claude-lock.json`. Each key under `resources` is the file's path exactly as the plan prints it, so a shell script can look an ID up with `jq`:

```sh
AGENT_ID=$(jq -r '.resources["./agents/summarizer.md"].id' claude-lock.json)
ENV_ID=$(jq -r '.resources["./environments/cloud.yaml"].id' claude-lock.json)
```

In these keys the leading `./` is part of the path. The first `ant apply` run writes `claude-lock.json` in the directory where the command runs, and the file should be committed. The two variables are what `ant beta:sessions create` needs.